"Set up JIT or SCIM provisioning" is an article in the Claude Help Center that describes how to configure provisioning for a team. As the title shows, it covers two provisioning options, JIT and SCIM. The article sits in the "Identity management (SSO, JIT, SCIM)" collection next to "Set up single sign-on (SSO)", which handles single sign-on as a separate topic.